**Q: My MCP server doesn't push "list changed" messages. Do I have to build that before cache lifetimes make sense? And if I add it later, should I drop the lifetimes?**

Neither step is needed. The Model Context Protocol (MCP) specification, version 2026-07-28, treats the time-to-live hint `ttlMs` and server-push notifications as complementary.

A server MAY provide `ttlMs` without advertising `listChanged: true` in its capabilities. The client then relies entirely on TTL-based freshness to decide when to re-fetch.

A server MAY also advertise `listChanged: true` and provide `ttlMs` together. In that setup the client can use the TTL to avoid unnecessary refetches between notifications, and a notification acts as an immediate invalidation signal for the cached response.